`claude_code_credential_revoked` is a Claude Compliance API activity type stating that a Claude Code credential was revoked. Four kinds of credential fall under it: a runner pool key, an agent proxy key, a runner token and a session token. The credential itself is never recorded. The activity can be isolated with a filter:

```
GET /v1/compliance/activities?activity_types[]=claude_code_credential_revoked
```